Deposits, journal entries and café takings are examples of revenue that can enter QuickBooks without any product attached. Money recorded that way cannot be seen in any product-level view, so a list of sales by product may describe only a small part of the business. Anthropic's Small Business plugin records this as Trap 5 in `small-business/shared/quickbooks-report-traps.md`, in the `anthropics/knowledge-work-plugins` GitHub repository, and the call it warns about is `qbo_accounting_get_sales_by_product_summary`.